**Questions and answers about the grow-pipeline skill**

Grow-pipeline is the skill in Anthropic's small-business plugin that has Claude research a market, build a prospect list, write outreach and log it.

**Is Apollo required?**
No. Apollo is one of the connectors on the full path, but Claude is instructed not to treat its absence as a blocker. Web research plus an export of the owner's customers is a path the skill was designed to support.

**Why is the list short?**
The skill tells Claude not to pad it. Its reasoning is that forty researched rows the owner will really call are worth more than five hundred scraped rows the owner bounces off.

**Can it use a tool the skill doesn't name?**
Claude offers `build-connector` when the owner wants a tool that isn't connected or listed. That skill looks in the connector directory first, uses Zapier otherwise, and never hand-builds against a raw API. The newly connected tool becomes one more optional connector under the same approval gates.

**Which format do the results arrive in?**
That depends on the `Output preference` stored in the `## Business context` block, a rule set by the shared style guide `../../shared/artifact-style.md`. A markdown file is never the default. With "best for skill" selected, the owner gets the visual artifact, an HTML page, because the result is a working list and not prose.

**What is suggested afterwards?**
Up to three follow-ups, minus any the owner already turned down that session. `speed-to-lead` is the natural next step and catches replies and new inbound before they cool. `/reactivate` targets customers already lost, and `growth-pulse` checks whether the push shows up in the numbers.